On the Claude marketplace, the Verified developer tier marks plugins from developers whose identity Anthropic has verified. One plugin carrying that tier appears in the Marketing, APIs and Websites categories and deals with answer engine optimization (AEO) for a user's own website. Atlan made it, and its full title is "AEO Skills: AI Visibility Audit and Reports".